A consultant who writes onboarding guides, Beatrix, supports two clients: one on a Claude Team plan and one on Claude Enterprise. New hires at the first client report being asked what to do with their own Claude accounts, while those at the second see nothing, and her single guide confuses both groups.

The plans differ in how a voluntary migration is surfaced. On a Team plan, people are prompted to choose when they accept the invite to the organization. Anyone who doesn't pick right away sees a reminder banner for about seven days, and Settings > Account > Close your personal account works at any time. On an Enterprise plan, no prompt appears on joining, so Settings > Account > Close your personal account is where people begin. Beatrix splits her guide by plan and notes that both paths start from the organization account.